**Our professor is choosing a supervision style for the legal-clinic plugin. Does that choice change what happens to routine stuff like appointment confirmations?**

It does. In the client-letter skill of the legal-clinic plugin, from Anthropic's claude-for-legal repository, routine correspondence may or may not trigger a flag, depending on the supervision style the professor chose. Under the lighter-touch style, routine letters go out after student review without a queue step. Under the formal queue style, even routine letters enter the queue. The skill takes its routing from the clinic's config file, `~/.claude/plugins/config/claude-for-legal/legal-clinic/CLAUDE.md`, so check the supervision style recorded there to see which path your letters follow.